**Q: Safe mode didn't fix my Claude Code issue, and I suspect my settings files themselves. How do I run with none of my configuration?**

When a problem survives `claude --safe-mode`, or the settings are suspect, combine three things. Launch from an empty directory. Set the `CLAUDE_CONFIG_DIR` environment variable to a fresh directory, which Claude Code uses in place of `~/.claude`. Pass `--setting-sources user` to turn off project configuration such as `.claude/settings.json`, `CLAUDE.md`, and `.mcp.json`. In Bash or Zsh the launch looks like this:

```bash
CLAUDE_CONFIG_DIR=~/claude-clean/config claude --setting-sources user
```

Two things carry over into this session: managed settings still apply, and connectors still load if you log in with a claude.ai account.